Agents in Claude Managed Agents live at `/v1/agents` as persistent, versioned resources. An agent is not a per-run parameter: it is created once, referenced by ID whenever a session starts, and updated in place when its configuration has to change, rather than being recreated. It is also a prerequisite. A session (`/v1/sessions`) references a pre-created agent by ID, so without an agent there is no session, and every flow begins with `POST /v1/agents`.